Plugins are reusable packages for Claude Code. A plugin can add skills, agents, hooks, MCP servers, and LSP configurations. Installing one doesn't require the terminal: the Claude Desktop app, where Claude Code is the Code tab, has a plugin browser that you open from the **+** button next to the prompt box in a local or SSH session. WSL sessions don't have plugins available.